The `skills` list in the Claude Messages API `container` parameter accepts Anthropic pre-built Agent Skills and custom (uploaded) Skills together. Each entry's `type` is `anthropic` or `custom`, and the request includes the code execution tool. This Python example pairs the Excel Skill, `xlsx`, with a custom DCF analysis Skill to build a financial model:

```python
client = anthropic.Anthropic()
dcf_skill_id = "skill_01AbCdEfGhIjKlMnOpQrStUv"

response = client.messages.create(
    model="claude-opus-5-6",
    max_tokens=4096,
    container={
        "skills": [
            {"type": "anthropic", "skill_id": "xlsx", "version": "latest"},
            {"type": "custom", "skill_id": dcf_skill_id, "version": "latest"},
        ]
    },
    messages=[
        {"role": "user", "content": "Build a DCF valuation model for a SaaS company"}
    ],
    tools=[{"type": "code_execution_20250825", "name": "code_execution"}],
)
```